`@anthropic-ai/sdk/resources/beta` (TypeScript) and `anthropic.types.beta` (Python) export the member input types for a custom driver of Claude's beta browser toolset, such as `BetaBrowserNavigateInput`. The base class and the result and context types come from another module: `@anthropic-ai/sdk/helpers/beta/toolsets` in TypeScript and `anthropic.tools.browser` in Python. A driver file therefore imports from both.

```typescript
import {
  BetaAbstractBrowserToolset20260801,
  type BetaBrowserNavigateResult,
  type BetaToolsetCallContext
} from "@anthropic-ai/sdk/helpers/beta/toolsets";
import type { BetaBrowserNavigateInput } from "@anthropic-ai/sdk/resources/beta";
```